**Q: I've got a folder full of articles, PDFs, screenshots and notes. Can Claude Cowork turn that into something readable, and will I know where each claim came from?**

Yes. According to Anthropic's Claude Cowork product guide, you connect the folder, ask Claude Cowork to read everything in it, and describe the brief you want. The guide's example prompt ends with these instructions:

```
Cite the source file for each claim. Save as competitive-brief.md in the same folder.
```

What comes back is a structured markdown brief, saved in the folder you specified, with inline citations that tie each point to a source file. The guide says Claude Cowork will usually ask a clarifying question or two before starting, about the audience, the length, or which sources to prioritize.